`CLAUDE_CODE_BS_AS_CTRL_BACKSPACE` tells Claude Code how to interpret the `0x08` byte, also written `^H`. A value of `0` means plain Backspace, a value of `1` means Ctrl+Backspace, and either one replaces the platform default. Left unset, Claude Code treats the byte as plain Backspace on macOS and Linux and as Ctrl+Backspace on Windows. Two Windows exceptions apply to that default: when `TERM_PROGRAM` is `mintty`, and when `TERM` is `cygwin`. Use `0` in a Windows terminal where Backspace removes an entire word.

```batch
set CLAUDE_CODE_BS_AS_CTRL_BACKSPACE=0
claude
```